Production-ready code, generated with no need for manual intervention or code snippets, and strong instruction following were the qualities that a Sourcegraph employee attributed to the Claude 3 models (Haiku, Sonnet and Opus), which Sourcegraph offered in its AI coding assistant Cody. The claim appears in Anthropic's Sourcegraph case study and belongs to software engineer Philipp Spiess.